`plugin_version` is the `type` of the object that the Claude Enterprise Plugins API returns from a create-version request. Its fields are `id` (prefixed `pluginver_`), `plugin_id`, `display_name`, `description`, `manifest_version`, `release_notes`, `created_by`, `content_scan`, `components`, `reach` and `created_at`. Right after an upload, the scan may not have a result yet, as in this excerpt:

```json
{
  "type": "plugin_version",
  "id": "pluginver_01Jd5sK2nQ8wE4rT6yU1iO3p",
  "content_scan": { "status": "processing", "assessment": null, "reason": null }
}
```